**No-split hill-climbing**

No-split hill-climbing improves a Claude-powered app against an eval without dividing the cases into train and test. It fits two situations: a small eval set, and a cross-case metric such as pairwise ordering or ranking, which fragments inside a slice. Every round scores the whole set. Reps, meaning repeated runs of each prompt, tighten the noise. The analyzer that proposes changes reads a few targeted failure transcripts instead of a fixed slice of cases.